**Q: After fifteen years of migrations, my view is that a rebuild only counts as finished once the old code is removed. Does anyone in the Claude Code startup guide agree?**

A: Yes, Tanay Tandon of Commure makes that point in "The Claude Code guide for startups" (August 20, 2026). His words: "A rebuild isn't done when the new path ships. It's done when the old path is gone." He also explained why removal used to go undone. Teardown, meaning the work of taking out the old path, "always lost the prioritization fight before: it's tedious and it ships no features." He described that problem in the past tense, since a Commure engineer now invokes a Claude skill to open removal pull requests and then reviews them.